# Installed artifact apps in Claude Desktop

An artifact is something Claude makes for you. With Install as app, a beta feature, an artifact can be installed as an app on a Mac, Windows, or Linux computer, which lets people build custom apps and share them. The installed app has its own window and icon and opens like any other app. It isn't available on web or mobile.

The beta is rolling out on the Free, Pro, Max, Ultra, Team, and Enterprise plans. Claude for Mac and Claude for Windows need version 6.28899.0 or later, and Linux needs version 18.19841.1 or later.

Installation doesn't make a copy. The window displays the same artifact, so an edit by you or another editor changes the app too. Opening it requires being online and signed in to Claude Desktop. The app can use Claude and your connectors as the artifact does, and its requests to Claude count toward your plan's usage limits, as does building it.

What installation adds is the ability to interact with the operating system when you explicitly allow it. An app must ask before using any of five permissions, and you answer "Allow" or "Don't allow":

- **Notifications:** show notifications while you use other apps.
- **Keyboard shortcuts:** respond to key combinations while you use other apps.
- **Float over other windows:** draw above other windows and read the mouse cursor's position on your screens.
- **Menu bar item (macOS) or system tray icon (Windows):** show an item there while the app is open.
- **Full access to this computer:** run programs and read, change, or delete files without asking each time.

A request carries a warning when the app comes from outside your organization or Claude can't tell who made it. The browser options "Add to Dock," "Add browser shortcut," and "Add to Home Screen" only add a shortcut and have none of these desktop features.